Arjun is designing a timeline for an event-planning agent's memory, showing who wrote each entry and who blanked it out, with times. He declared the "who" columns as plain strings, and his parser rejects the sample data.

In the example memory version returned by the Claude API's beta Redact a Memory Version endpoint, `created_by` and `redacted_by` are objects, while `created_at` and `redacted_at` are timestamp strings. A memory version is one entry in a memory's history. The relevant part of the example looks like this:

```json
{
  "created_at": "2019-12-27T18:11:19.117Z",
  "created_by": {"session_id": "x", "type": "session_actor"},
  "redacted_at": "2019-12-27T18:11:19.117Z",
  "redacted_by": {"session_id": "x", "type": "session_actor"}
}
```

Arjun changes both "who" columns to nested structures with `session_id` and `type`, and parses the two time fields as dates. The value `session_actor` is the type shown in the example.